`@anthropic-ai/sdk` 0.88.0 for TypeScript and `anthropic` 0.92.0 for Python are the minimum SDK versions for listing the output files of a Claude Managed Agents (beta) session with `files.list`. The listing depends on `scope_id`, the parameter that filters Files API results by session ID, and earlier releases of both packages do not type it. The call also needs `managed-agents-2026-04-01` passed explicitly in `betas`.